Marek runs an MCP server for a warehouse inventory system and keeps a hand-edited list of how clients may receive stock alerts. The list goes stale whenever he changes the deployment.

Under the non-normative SDK guidance in SEP-3415, the MCP Events Extension (created 2026-10-05, status Final), an author does not declare delivery modes by default. The SDK infers them from configuration and transport, then fills the `delivery` array in `events/list` responses:

- Poll SHOULD be on by default. It is backed by the author's check function, which finds changes since a cursor, or otherwise by the SDK's ring buffer of emitted events.
- Push is available when the transport supports streaming, meaning Streamable HTTP or stdio.
- Webhook is available when the server has `webhook_ttl` configured.

Modes that the author explicitly disables are removed from the array. With such an SDK, Marek states only the modes he opts out of.